A father of two studying in early-morning blocks has mapped out his weeks in advance. He wants today's practice questions to follow that schedule without having to decide afresh each morning.

In the law-student plugin of Anthropic's claude-for-legal repository, the `study-plan` skill writes a plan file, and the `bar-prep-questions` skill loads it when it exists:

```
~/.claude/plugins/config/claude-for-legal/law-student/study-plan.yaml
```

The file tells Claude what subject is scheduled for today and which subtopics remain weak. If the plan has a session scheduled for today, or specifies weak subjects to weight, `bar-prep-questions` instructs Claude to honor it. So if his plan sets Evidence for this morning, Claude follows that schedule. The plan is read alongside his `CLAUDE.md` profile, which holds his jurisdiction, exam format, weak subjects and prep course.